# Code review: a client-mail tracker

A contributor submitted this TypeScript listener for the email-agent demo in Anthropic's claude-agent-sdk-demos repository. A listener is a script that runs on an email event, and this one should label messages that the user sends to clients.

```typescript
export async function handler(email: Email, context: ListenerContext): Promise<void> {
  await context.addLabel(email.subject, "client-sent");
}
```

**The event is right.** The file's `config` uses `email_sent`, which triggers when the user sends an email and hands the handler the sent `Email` plus the `ListenerContext`.

**There is no filter.** As written, every outgoing message gets the label. `ListenerConfig` has no filter fields, so the check belongs at the top of the handler as an early return, ahead of any `context` call.

**The identifier is wrong.** `addLabel(emailId, label)` expects an email ID, and the value to pass is `email.messageId`. The compiler did not object because `subject` is a string too. On the `Email` type, `messageId`, `from`, `to`, `subject`, `body` and `date` are all strings, `isRead` and `hasAttachments` are booleans, and `labels?: string[]` is optional.

The same `emailId` parameter appears in the other email actions: `archiveEmail`, `starEmail`, `unstarEmail`, `markAsRead` and `markAsUnread` take only the ID, while `removeLabel` takes an ID and a label. All of them are async and return `Promise<void>`.

**Suggested revision:**

```typescript
export async function handler(email: Email, context: ListenerContext): Promise<void> {
  if (!email.to.includes("client")) return;

  await context.notify(`Sent to client: ${email.subject}`);
  await context.addLabel(email.messageId, "client-sent");
}
```

The added `notify` call tells the user which message was tracked.